Before handing in her old laptop, a backend developer copied the app's whole data folder and then couldn't find a single line of her coding conversations in the copy. Claude Desktop on third-party (3P) splits Code session data across two places. The `claude-code-sessions/` folder in the application-data directory holds only the session records: each session's working folder, settings, title, and sometimes a short summary. The conversation transcripts are in Claude Code's own store at `~/.claude/projects/`, which is outside the application-data directory. Her copy therefore contains the records without the conversations. To capture the transcripts too, she has to copy `~/.claude/projects/` from the old laptop in addition to the application-data directory.